`model_binding_mismatch` reports that a Claude conversation was sent to a model unable to read the thinking produced earlier in it. Typical routes are a downgrade, a switch to a cheaper model, or a fallback. The result comes from the model check of preserved thinking, which asks whether the current model reads blocks from the model recorded in each block's `signature`. It carries no `pattern` and no header. To find the cause, look at code that picks model IDs per turn, and at router or fallback logic.